**Handover note for an engineer taking over a Compliance API ingestion pipeline**

Your pipeline reads Security posture activities from Anthropic's Compliance API and saves them as events in the Open Cybersecurity Schema Framework (OCSF), an open schema for security events. The conversion is your code's job. It runs once an activity has been read and before it is written to storage. Anthropic's mapping targets OCSF 1.6.0, so if the validator ever moves to a different release, compare each attribute with that release first.

Some values in each event come from the pipeline, because no activity field supplies them:

- `metadata.version` is `1.6.0`.
- `metadata.product.vendor_name` is `Anthropic`, and `metadata.product.name` is `Compliance API`.
- `metadata.logged_time` is the moment the pipeline stored the activity (`stored_at`), as milliseconds since the Unix epoch.
- `metadata.profiles` contains `host`.
- `severity_id` is `1` (Informational).

Colleagues may ask you to raise `severity_id` for events that look worrying. The mapping keeps it at `1` for every event. Priority belongs to an alert, and it is set in the detection rule that raises the alert, so direct such requests to whoever maintains the rules.

You may also meet an activity field that the handler has no code for. Do not drop it. Write it to the `unmapped` object under its Activity Feed name, just as you do for known fields that lack an OCSF attribute. The opposite case is a field that is missing from the activity or holds `null`. The event then omits the matching OCSF attribute entirely.